# Symptom index for on-call: web tools in Claude Managed Agents

Use this index when the `web_search` or `web_fetch` tool of a Claude Managed Agents agent misbehaves.

**Symptom: saving the configuration returns a 400 although every hostname looks right.**
Format is only part of the check. On agent create or update, and on session create or update that supplies `tools`, the platform also refuses a domain that Anthropic's crawler may not access and a `timezone` that is not a valid IANA name. A message ending `not a country the search provider supports` points at `user_location.country`.

**Symptom: the agent saved cleanly, but a session emitted `session.error` and is `idle`.**
A session validates the web tool configuration again the first time it initializes the tool. A setting that passed earlier may no longer be valid at that point. The session does not retry, so waiting changes nothing. Recovery has three parts:

1. Correct the setting on the affected session with a session tools update.
2. Make the same correction on the agent, or new sessions will not get the fix.
3. Send a new `user.message` to the session.

**Symptom: in a multiagent session, one roster agent's web calls all fail with `url_not_allowed`.**
A roster agent (an agent on the coordinator's roster) is bound by its own allow-list and also by those of its callers and of the coordinator. Compare them. When they share no domain, for example `arxiv.org` on the coordinator and `example.com` on the roster agent, nothing is reachable. The tool is not removed in that case: it stays available, every call fails, and the tool description informs the model. Prevent it by keeping each roster agent's `allowed_domains` inside the coordinator's.